# Three levels of debugging for MCP integrations

Debugging a Model Context Protocol (MCP) integration draws on three tools, and each one looks at the system from a different position.

The first is the MCP Inspector, an interactive testing UI. It is transport-agnostic, meaning that it connects to servers that use the stdio transport and to servers that use Streamable HTTP. With it a developer invokes a server's tools, prompts and resources and watches the notification stream. The Inspector is the recommended first stop, before server logs or client tooling.

The second is server logging, which records what the server does from the inside. There are two recommended channels: structured logs written to stderr (standard error), which applies to the stdio transport, and OpenTelemetry, which applies to all transports. A third channel, logging over the protocol itself with `notifications/message`, is deprecated as of protocol version `2026-07-28`.

The transport decides where logs end up. A host application automatically captures whatever a local stdio server writes to stderr. A Streamable HTTP server gets no such treatment, because the client does not capture its stderr. Its developer relies on their own server-side log aggregation or on OpenTelemetry, and inspects requests and SSE streams with standard HTTP tooling such as curl or the Network panel in browser DevTools.

The third tool is on the client side. Most MCP clients expose logs and connection state through developer tools. Claude Desktop is one example, and for other clients the client's own documentation explains where to look.